**The PubMatic MCP connector for Claude**

PubMatic has a listing in the Claude marketplace for its MCP connector, an integration that links a PubMatic account to Claude. With it, a person manages PubMatic campaigns, deals, reporting, and inventory directly from Claude in natural language. The listing describes the connector as one that "brings agentic AdTech into Claude."

Use begins with connecting a PubMatic account. After that, the user writes conversational prompts to run reporting, to troubleshoot and manage deals, and to configure inventory.

What a given user can do is not the same for everyone, because the available tools depend on the type of PubMatic account. The listing sorts its capabilities among three account groups: Publisher, Buyer or Activate Advertiser, and Demand Partner. The connector shows only the tools to which the authenticated account is entitled, so two people who connect accounts of different types can see different sets of tools in Claude.

Under its Tools heading, the marketplace listing names four tools:

- `deal_management`
- `deal_troubleshooting`
- `publisher_reporting`
- `sites_and_adtags`

This list of four names should be read together with the entitlement rule. A tool's presence on the listing does not mean that every connected account will see it, since the account type decides which tools the PubMatic connector displays.